Grace, an IT manager, wants a readable table of the workspaces tied to one Claude API federation rule, with names rather than only IDs. She needs to know which columns the data can fill.

The List Federation Rule Workspaces endpoint (`GET /v1/organizations/federation_rules/{federation_rule_id}/workspaces`, called with an `org:admin` OAuth access token) supplies them. In the example 200 response, an item in the `data` array looks like this:

```json
{
  "created_at": "2024-10-30T23:58:27.427722Z",
  "created_by_actor_id": "created_by_actor_id",
  "federation_rule_id": "federation_rule_id",
  "type": "federation_rule_workspace",
  "workspace_id": "workspace_id",
  "workspace_name": "workspace_name"
}
```

Grace can map `workspace_name` and `workspace_id` to her first columns, then add the `created_at` timestamp and `created_by_actor_id`. The `type` value is `"federation_rule_workspace"`, and `federation_rule_id` is present on the item too.